"I fixed it, and it still says no." A developer of a museum-loan paperwork tool has just chosen a default workspace in the Claude Console, yet swapping a gallery's approval code for tokens keeps returning `unauthorized_client`. She considers undoing the change.

The change is probably still on its way. With Claude Platform OAuth linked billing (beta), a saved setting can take a few minutes to reach `auth.claude.com`, the service that performs the code exchange. A refusal right after a fix calls for waiting and retrying with the same authorization code, which the refusal doesn't use up.

The retries run against a clock, though. The code lasts 5 minutes, and the delay can outlast it. Once the code has expired, further exchanges with it are pointless: send the gallery to approve again and exchange the new code.